A platform engineer already has a settings file for a web-browsing agent and plans to reuse its keys for an agent that drives a desktop. He wants to check whether the two lists match.

They differ. The computer toolset of the Claude Messages API (`computer_toolset_20260801`) accepts overrides in `configs` for seventeen members, the parts of the computer tool family: `type`, `cursor_position`, `double_click`, `hold_key`, `key`, `left_click`, `left_click_drag`, `left_mouse_down`, `left_mouse_up`, `middle_click`, `mouse_move`, `right_click`, `screenshot`, `scroll`, `triple_click`, `wait` and `zoom`.

Keys such as `navigate`, `hover` and `scroll_to` belong to the browser toolset (`browser_toolset_20260801`) and are not on this list, while `cursor_position` appears only among the computer members. All seventeen are enabled by default, and the overrides are sparse, so he adds keys only for members he wants to change.